`"type": "base64"` is the only image source that works for Claude vision on Amazon Bedrock, Amazon Bedrock (bedrock-runtime) and Claude Models on Google Cloud (Google managed). An image block that uses `"type": "url"` or `"type": "file"` must be rewritten before it runs there. The allowed request size is also smaller on all three, and the two Bedrock platforms limit each image to 5 MB (base64-encoded). The rewritten block looks like this in Python:

```python
image_block = {
    "type": "image",
    "source": {
        "type": "base64",
        "media_type": "image/png",
        "data": "iVBORw0KGgoAAAANSUhEUgAAAAEAAAABCAIAAACQd1PeAAAADElEQVR4nGP4z8AAAAMBAQDJ/pLvAAAAAElFTkSuQmCC",
    },
}
```